Kofi leads a team of policy researchers and is drafting guidance on reviewing what Claude produces. So far he has only his own instincts, and he wants evidence of how other people actually do it.

Claude Academy's AI Fluency collection includes "Anthropic Education Report: How people check Claude's work". Anthropic asked 129 Claude Academy participants what discernment, one of the four Ds in the 4D framework, looks like when they work with Claude. The report has three main findings. Checking Claude's work usually means verifying it against something external. Lack of domain expertise is the biggest barrier. Errors caught too late spur new discernment habits. Kofi can read it in the collection's "Understand how AI behaves" group and compare those findings with his draft.